Post-generation claim verification takes place after Claude has finished writing its response. The prompt directs Claude to go back through what it wrote and find a supporting quote for each claim. The rule for failures is strict: if no quote can be found for a claim, Claude must retract it. This check is part of verifying with citations, a basic strategy against hallucinations (factually incorrect or context-inconsistent text). It lowers the risk significantly but is no substitute for validating critical information.